**Controlling which commands skip the sandbox**

An admin who wants to decide which commands escape file and website restrictions can block people from adding entries to the list of commands that run outside them. Anthropic shipped this admin control during the week of December 7–11, 2026. The restrictions in question come from the Claude Code sandbox, which sets the files and websites that Claude's commands are able to reach.